The same refusal script behaves differently on two laptops in Yuki's support-engineering team. On hers, running Claude Code v2.1.284, a question from an MCP server is declined. On a colleague's machine, a few versions behind, the refusal has no effect.

The script is an Elicitation hook, which Claude Code runs when an MCP server requests user input mid-task, and it declines by printing a top-level field:

```json
{
  "decision": "block"
}
```

Claude Code ignored a top-level `decision` from `Elicitation` and `ElicitationResult` hooks from v2.1.105 until the fix in v2.1.284. `ElicitationResult` is the related hook that runs after a user responds to such a request. The colleague's version falls inside that range, so moving to v2.1.284 or later resolves it. An Elicitation hook can also decline by exiting with code 2 or by returning `"action": "decline"` inside `hookSpecificOutput`.